**Q: Will our MCP server always be told to cancel when Anthropic gives up on an MCP Task?**

Only in some cases. In Claude Managed Agents (beta, header `managed-agents-2026-04-01`), an MCP Task is a long-running MCP call in a session with async tools. Anthropic's server checks its status until it ends, but sometimes closes the call with an error result instead.

A cancel request is sent when Anthropic's server ends the script, such as at an interrupt, or when the task asks for input, which a session can't give.

None is sent when the call reaches its time limit, when your server rejects a status check, or when status checks keep failing.

After such an error result, the work might still complete on your server.